**Q: Claude's security scan blocked a skill I uploaded to our Enterprise account. It's my upload, so surely I can just override it?**

Being the uploader doesn't give you that ability. In a Claude Enterprise organization with **Skill and plugin security scanning** on, a skill found to have malicious content is blocked and can't be used. The person who uploaded it can't override the block unless they're an Owner, a Primary Owner, or hold a role with the Libraries permission set to "Can manage." If none of those describes you, you can't override the block yourself.